**Q: My host was offline for a week. How do I resume MCP events without being flooded by the backlog?**

Send your persisted `cursor` together with `maxAgeMs`, an optional integer number of milliseconds. In the MCP Events extension (SEP-3415, created 2026-10-05), poll, push and webhook all accept it. The server begins replay from whichever is later: the supplied cursor, or `now − maxAgeMs`. With a week-old cursor and `maxAgeMs: 300000`, you get at most the last five minutes of events.

The parameter is ignored in two cases. One is when `cursor` is `null`, because `null` already means "now", so `maxAgeMs` cannot fetch events from before the subscription started. The other is event types that do not support replay.